**Why One Question Can Need Several Tool Calls**

An application that gives Claude more than one tool has to be ready for questions that no single tool can answer. A tool, in this sense, is a function that lives in the developer's code and that Claude can ask to have run. Some answers depend on a chain of such functions, where the output of the first is needed before the second can be called. The result is a multi-turn conversation: Claude makes several tool requests, one after another, before it gives the user a final answer. The application is responsible for managing this back-and-forth automatically.

The Claude Academy course on Claude with Google Cloud's Vertex AI illustrates the idea with the question "What day is 103 days from today?" Answering it takes two steps. In the example, Claude first asks for `get_current_datetime`, because the calculation needs today's date. The server runs that function and reports back. Claude then asks for `add_duration_to_datetime` to move 103 days forward, and the server runs that one too. Only after the second result arrives does Claude have enough information to reply.

Two kinds of content block carry this exchange. A ToolUse block is Claude's request for a tool. A ToolResult block holds the function's output on its way back to Claude. Between the two, the developer's own server does the work of calling the function.

To handle this pattern, the application runs a conversation loop that keeps going until Claude stops requesting tools. After each response it makes one check. A response that asks for no tool is the final answer. A response that does ask for one means the application runs the tool and goes around again.